**Getting message types for a Python MCP prompt**

A prompt function in a Python Model Context Protocol (MCP) server hands back messages, so it needs one type for its return annotation and another to wrap the instruction text it builds. Annotating the result as `list[base.Message]` covers the first need, and calling `base.UserMessage(prompt)` covers the second. Both come from a single import of `base`:

```python
from mcp.server.fastmcp.prompts import base

messages = [base.UserMessage("Reformat this document in markdown.")]
```